**Q: I've worked with the Admin API for a while, and I want to join spend limit events from the compliance feed to the limits it returns. There seem to be two ID fields. Which do I use?**

Join on `tagged_spend_limit_id`. In the Claude Compliance API feed (`GET /v1/compliance/activities`), that field is the spend limit's tagged ID, a prefixed identifier such as `"spl_01..."`, in the form the Admin API returns it. It appears on `platform_spend_limit_created`, `platform_spend_limit_updated` and `platform_spend_limit_deleted`.

The other field, `spend_limit_id`, is the limit's UUID. It belongs to the updated and deleted activities, and it isn't one of the created activity's fields. Both identifiers are optional and can be `null`, so handle records that lack the one you match on.